**Q: I'm building my first test set for a Claude app. Surely a small batch of cases carefully graded by people beats a big pile graded by a machine?**

The advice runs the other way. For an eval set, meaning the collection of test cases used to measure your app's answers, a larger number of automatically graded cases is better than fewer cases with high-quality human grading. That guidance comes from a reference answer in the Claude Cookbook's guide on retrieval augmented generation, published in July 2024. The guide's own end-to-end evaluation was automated: in the recorded run, Claude 3.5 Sonnet judged answers from Claude 3 Haiku across 100 questions, comparing each one with a reference answer and returning a true or false verdict.